**How to fold one subagent into a main agent loop**

A subagent is an agent with its own context window, tools and instructions, run by a coordinator. Folding it in means turning its prompts into skills (written guidance on how a team does its work) and its API calls into MCP tools that the main agent uses directly. Anthropic's October 22, 2026 article on folding subagents holds that more subagents can be converted this way as models get more capable and agents get longer running. It also says the move need not happen in one step, and recommends the following cycle.

1. **Build a small end-to-end eval.** The Claude API skill `/claude-api build-eval` can help a central team create this first set. The same skill can help produce the small evals that each team ships with its own skill.
2. **Fold in a single subagent.** Replace it with a skill plus tools and leave the others alone.
3. **Tune the folded version.** `/claude-api hillclimb` can iteratively improve an app against an existing eval. Let it iterate on the new skill and tool descriptions, then check whether the folded version matches or beats the subagent it replaced. The article calls this the "folded in vs kept" comparison. The skill can also be applied to the system prompt.
4. **Decide from the results.** Keep the component as a subagent only if the folded version scores worse.
5. **Repeat** with the next subagent.

Step 3 depends on step 1, because `/claude-api hillclimb` works against an eval that already exists.